# Reference: which identifier goes where in Claude API federation on AKS

Workload Identity Federation (WIF) from Azure Kubernetes Service (AKS) through Microsoft Entra ID involves several similar-looking identifiers. This table maps each one to its origin and its use.

| Identifier | Origin | Used in |
|---|---|---|
| Managed identity Client ID | `az identity show --query clientId` | Kubernetes service account annotation; `AZURE_CLIENT_ID` in the pod; `azp` claim |
| Managed identity Object (principal) ID | `az identity show --query principalId` | `sub` and `oid` claims; the Anthropic rule matches `oid` |
| Audience app registration client ID (`<APP_ID>`) | The app registration representing the Claude API audience | `aud` claim; the rule's `audience` |
| Tenant ID | Microsoft Entra tenant | `tid` claim; `iss` of `https://login.microsoftonline.com/<TENANT_ID>/v2.0` |
| `api://AzureADTokenExchange` | Fixed by Entra | `--audience` of the federated credential |

The first two rows come from one user-assigned managed identity created with `az identity create`. The claims belong to the Entra-issued token (`ver` of `2.0`) that the pod's `client_credentials` exchange returns, and that token has the same claim shape as a managed identity token.

Two different things are called an audience. The federated credential makes the managed identity trust the cluster's OIDC issuer for one specific service account, named in `--subject system:serviceaccount:<namespace>:<service-account>`. Its audience, `api://AzureADTokenExchange`, is what Entra expects on incoming Kubernetes service account tokens and has no connection to the Claude API app registration.

The Anthropic federation rule uses the other audience. Its `audience` must equal the Entra token's `aud` exactly, which for v2.0 tokens is `<APP_ID>`:

```json
"match": {
  "audience": "<APP_ID>",
  "claims": {
    "oid": "9f8e7d6c-1a2b-3c4d-5e6f-...",
    "tid": "<TENANT_ID>"
  }
}
```